Giving Claude access to outside context and tools can mean writing a great deal of integration code, with the developer building every tool function personally. A communication layer exists to remove that chore: it supplies Claude with context and tools while the implementation work moves to specialized servers. That layer is the Model Context Protocol, abbreviated MCP, and the servers doing the work are known as MCP Servers.